Teams building financial AI agents for discounted cash flow (DCF) modeling, comparable analysis, earnings interpretation or risk assessment can use existing prompts for those four tasks. By Anthropic's account, the prompts are battle-tested and capture best practices from leading financial institutions. The collection is the Financial Prompt Library, part of Anthropic's Financial Analysis Solution (FAS).